**Briefing: Personal Finance in Claude**

*What was announced.* On November 5, 2026, Anthropic introduced Personal Finance in Claude. The company said the feature would start rolling out in beta that week, in the US, on three plans: Pro, Max, and Ultra.

*What it is.* Personal Finance lets a person securely connect bank and card accounts and then ask Claude about their money in their own words. Anthropic presented it as an alternative to opening every banking app and doing the math oneself.

*Limits on access.* The connection is read-only. Personal Finance can't move, manage, or invest the user's money.

*Commercial stance.* There are no ads or sponsored recommendations in Personal Finance, which matches the rest of Claude. The feature also has no credit cards, loans, or savings accounts of its own to offer. Anthropic's stated reason is "so your money questions get a straight answer."

*Direction as of the announcement.* Anthropic called Personal Finance "a first step." Its view was that, for life's bigger money decisions, people are best served by Claude working alongside the licensed professionals and regulated firms they trust. The company said it was exploring how to make that possible in Claude, and it asked to hear from banks, wealth managers, and financial services companies that want to help shape it.